Omar designs a game for remote team offsites that runs inside Zoom. He has two timing questions: how the app learns that its group-use mode has changed, and how it learns that the surface for drawing an immersive scene or camera view is ready.

The Zoom Apps SDK answers each with an event, both listed in the partner-built Zoom plugin's zoom-apps-sdk skill. `onCollaborateChange` fires when Collaborate mode state changes. `onRenderedAppOpened`, grouped under Layers events, fires when an immersive or camera rendering context has opened, which signals that the rendering context is ready.

```javascript
zoomSdk.addEventListener('onCollaborateChange', (event) => {
  console.log('Collaborate state:', event);
});

zoomSdk.addEventListener('onRenderedAppOpened', (event) => {
  console.log('Rendering context ready');
});
```

Each name has to be in the `capabilities` array, and Omar registers the listeners only after a successful `zoomSdk.config()` call.